**Reducing a project's Claude API spend from Claude Code**

A developer whose existing project spends more than wanted on the Claude API can have Claude Code profile that spend and try model choice, effort, batch, token hygiene and caching, measuring each change individually. This arrived on August 26, 2026, in version 2.1.247. That version also gave the `/claude-api` skill Admin API material on CMEK, workload identity federation, rate limit reports, API keys, workspaces, invites and organization members. The cost workflow was started with `/claude-api cost-optimize`.